"experiment" is the hashed/sealed experiment workflow framework included in MethodSeal, a Claude marketplace plugin for pre-registering and hash-sealing a methodology. Its description says to auto-invoke it when the operator makes certain requests. The requests it names include "start an experiment", "pre-register", "design an experiment", "seal the pre-reg" and "run the eval/ablation", and the list continues with others beyond these five.